**Signs that an Agent Proxy can't keep its setup through an update**

Before updating Claude Code's self-hosted Agent Proxy, search its systemd service file and drop-ins for `PermissionsStartOnly` or an `Exec` prefix with `+` or `!`, because nothing there may run as root. The proxy's account must be a dedicated non-root one that gains root neither from `sudo` nor from a group, counting groups named in `Group=` or `SupplementaryGroups=`. Only that account and root may be able to alter the program, settings, and request hooks. Failing any of these rules out an in-place update, the kind that retains the account, key path, settings, and CAs.